# How to update a telemetry destination on Claude Platform on AWS with curl

A telemetry destination is the OTLP/HTTP endpoint to which an organization's OpenTelemetry spans are delivered. These steps change one through Claude Platform on AWS.

**1. Set the variables.** The command reads `AWS_REGION`, `AWS_ACCESS_KEY_ID`, `AWS_SECRET_ACCESS_KEY`, `AWS_SESSION_TOKEN`, `ANTHROPIC_AWS_WORKSPACE_ID` and `DESTINATION_ID` (the `tdst_...` ID of the destination).

**2. Start from this pattern.**

```bash
curl https://aws-external-anthropic.$AWS_REGION.api.aws/v1/organizations/telemetry_destinations/$DESTINATION_ID \
    -H 'Content-Type: application/json' \
    -H 'anthropic-version: 2026-10-21' \
    --aws-sigv4 "aws:amz:$AWS_REGION:aws-external-anthropic" \
    --user "$AWS_ACCESS_KEY_ID:$AWS_SECRET_ACCESS_KEY" \
    -H "x-amz-security-token: $AWS_SESSION_TOKEN" \
    -H "anthropic-workspace-id: $ANTHROPIC_AWS_WORKSPACE_ID" \
    -d '{}'
```

**3. Check the signing options.** This request carries no Anthropic API key as a bearer token. Curl signs it with AWS Signature Version 4 (SigV4): `--aws-sigv4` gives the region and the signing service name, `aws-external-anthropic`, while `--user` gives the access key ID and secret access key, joined by a colon.

**4. Keep the two AWS-specific headers.** The session token travels in `x-amz-security-token`. The workspace ID travels in `anthropic-workspace-id`, a header that the equivalent requests to the direct Claude API and to Google Cloud (Anthropic managed) leave out.

**5. Fill in the body.** The `{}` above is a placeholder, because an update needs at least one field. To rename the destination, for instance, use `-d '{"display_name": "Staging collector"}'`; the name can be 1 to 255 characters. Omitted fields keep their stored values, except that a change of the endpoint's hostname or port removes the registered headers.

If the API answers with a 409 `conflict_error`, another request changed the destination during the update. Read the destination again and retry.